Leila, an owner of a marketing agency's Claude organization, is drafting a note to staff listing which phone apps will stop working next week. Several colleagues use Claude Duet on their phones, and she can't tell whether it belongs on the list.

It does. The Mobile app restriction setting, available on Team and Enterprise plans, handles Claude Duet's mobile apps the same way as Claude for iOS and Claude for Android. Block unmanaged apps blocks them, and so does Block all mobile apps. Her note should mention two differences. Claude Duet may show wording other than "Not available in this app", and dictation, read aloud and new voice calls may still work in its mobile apps.